**Q: Before I try Anthropic's diligence meeting prep skill, what information should I have ready? I'd rather not go hunting mid-conversation.**

Have five things on hand, since the first step of the dd-meeting-prep skill (private-equity plugin, anthropics/financial-services repository) tells Claude to ask for them. The first is the meeting type: management presentation, expert call, customer reference, advisor check-in or site visit. Next come the attendees from the target company or third party. Third is the topic focus, either a full business overview or a specific workstream, meaning financial, commercial, operational or tech. Claude also asks what you already know from prior meetings, the CIM (confidential information memorandum) and data room findings. The last item is your key concerns, the specific issues you want to probe.